# How to handle advisor results when the advisor model can change

An application on the Claude Messages API may swap the model behind the advisor tool (beta header `advisor-tool-2026-03-01`) partway through a conversation. The advisor is the model that the executor, the request's main model, consults for guidance.

**1. Expect both result forms.** Claude Opus 4.8, Opus 4.7, Opus 4.6, Sonnet 5 and Sonnet 4.6 answer in plaintext as `advisor_result`. Any other advisor, `claude-opus-5-6` included, answers with the encrypted `advisor_redacted_result`.

**2. Find the calls.** Each successful consultation leaves a `server_tool_use` block named `"advisor"`, then an `advisor_tool_result` block that points back to it through `tool_use_id`. This Python function takes the assistant content as parsed JSON dictionaries:

```python
def log_advice(content):
    for block in content:
        if block["type"] != "advisor_tool_result":
            continue
        result = block["content"]
        if result["type"] == "advisor_result":
            print(block["tool_use_id"], result["text"])
        elif result["type"] == "advisor_redacted_result":
            print(block["tool_use_id"], "encrypted advice")
        if result.get("stop_reason") == "max_tokens":
            print("advisor output reached its cap")
```

**3. Treat `stop_reason` as optional.** The function uses `.get` because either variant includes the field only if the tool definition sets `max_tokens`. The value describes why the advisor's sub-call ended and draws on the same values as the top-level Messages API `stop_reason`, usually `"end_turn"`.

**4. Leave the blocks untouched.** The function only reads. Later requests must carry plaintext and encrypted results alike without modification, and the server handles decryption for the executor.

**5. Check for thinking blocks before switching.** A new advisor `model` means an edited `tools` array, which needs additional care when thinking blocks are in the conversation.